To make its work more relevant, Claude can reach into many of the tools, databases and applications that people use. A person checking whether one specific service can be linked should look it up on Anthropic's Connectors page. The mechanism behind these links is called connectors, according to the answer that Anthropic's Claude product overview page gives to the question "What apps does Claude work with?"